Before trusting a POST that claims to report a Claude Managed Agents state change, your server has to check its signature and parse it into an event. Writing that check yourself is discouraged, because the Anthropic SDK does both steps in one beta method. Give it the unmodified request body and pass the headers through untouched, as in this Python Flask fragment:

```python
body = request.get_data(as_text=True)
event = client.beta.webhooks.unwrap(body, headers=dict(request.headers))
data = event.data
```

That method is `client.beta.webhooks.unwrap()`, and its return value is the verified, parsed event.